# Message Batches are scoped to a Workspace

Message Batches, the groups of Messages requests submitted to Claude's Message Batches API, are scoped to a Workspace in the Claude Console. The Workspace that a request runs in determines what the request can see. It can view all batches that were created within that Workspace, along with the results of those batches.